To get restriction and ban information back into Claude API user profile responses after it has gone missing, trim one value from the request instead of clearing a whole header. If neither `enforcement_status` nor `enforcement_actions` appears, or a list filtered with `enforcement_status[]` returns a `400`, look at `anthropic-beta`. Other betas in that header should be kept. The value to delete is the user profiles beta: `user-profiles-2026-09-04` or any earlier user profiles beta.